**Comparing the six tools of the LogRocket plugin for Claude Code**

The LogRocket plugin for Claude Code comes with six tools: `list_organizations`, `list_projects`, `use_logrocket`, `find_sessions`, `watch_sessions` and `build_metric`. They differ in what they act on and in how broad a request they serve.

| Tool | Purpose |
|---|---|
| `list_organizations` | Discovering the user's LogRocket resources |
| `list_projects` | Discovering the user's LogRocket resources |
| `use_logrocket` | Broad natural language queries |
| `find_sessions` | Filtering sessions by user, URL, timeframe or events |
| `watch_sessions` | Examining specific session details and user behavior |
| `build_metric` | Querying analytics data directly |

Two of the six, `list_organizations` and `list_projects`, share the role of discovery: they show the user which LogRocket resources exist. The general-purpose tool is `use_logrocket`, which takes broad questions phrased in natural language.

The two session tools divide their work between narrowing and inspecting. With `find_sessions`, sessions are filtered on four criteria, namely user, URL, timeframe and events. With `watch_sessions`, the attention moves to the details of a specific session and to how the user behaved in it.

Analytics belong to `build_metric`, which queries LogRocket analytics data directly. Among the example prompts in the plugin's marketplace listing is a request for a metric: "Build a metric showing page load times for /dashboard over the past month".